The charts reference of Anthropic's claude-tag-oncall plugin states that a chart in an incident thread is "evidence, not decoration". It fixes three shapes (time chart, volume graph, ingress/egress graph) so that every incident gets the same readable pictures. Its authority has limits. The built-in `dataviz` skill still governs form and colour for ordinary charts, and the reference wins only for its three shapes where the two differ. The rules of the skill that loads it, such as the "Only what's important" test in `incident-investigate`, still decide whether, where and how a figure posts.